The build machine at a vineyard's online shop still runs a Go toolchain that nobody has upgraded in a long while. Now the shop wants tasting notes drafted by Claude, and the developer has to decide whether an upgrade comes first.

The library for this job is the Anthropic Go SDK, which lets applications written in Go call the Claude API. Its minimum Go version is 1.25, and any later release also qualifies. If the build machine has something older than 1.25, the toolchain has to be upgraded before the SDK is adopted. The same floor applies to the developer's laptop and to any other machine that compiles the shop's code.

With Go 1.25 or newer in place, the dependency is added like this:

```bash
go get github.com/anthropics/anthropic-sdk-go/v2
```